Snow conditions change overnight, so a ski resort's Java backend uploads a fresh slope report for Claude every day. The developer keeps a home-made table of upload times to work out which reports have gone stale, and would prefer each upload to carry its own one-day lifetime.

The Claude Files API lets an upload do that. Adding `expiresInSeconds` to the `FileUploadParams` builder with a long value sets when the file expires, counted from the upload. One day is `86400L`.

```java
FileMetadata temporary = client.files().upload(
    FileUploadParams.builder()
        .file(Paths.get("/path/to/doc.pdf"))
        .expiresInSeconds(86400L)
        .build());
```

Allowed values run from 3,600 to 7,776,000 seconds, and the setting can't be changed afterwards. A message that references the report after it expires fails. File expiry is not a guaranteed-deletion control. The Files API is out of beta and needs Java SDK 2.56.0 or later for `client.files()` with no beta header.